**The reasoning panel that goes quiet**

A trip-planning chat app has a side panel that displays a condensed account of Claude's reasoning as it happens, which reassures travelers that the itinerary is coming. After a test upgrade to a 5.6 model, the panel stays empty while Claude reasons and fills only afterward. Testers think that the app has frozen.

That panel shows thinking summaries, and their timing explains the symptom. On Claude Opus 5.6 (`claude-opus-5-6`) and Claude Sonnet 5.6 (`claude-sonnet-5-6`), thinking summaries arrive after the reasoning ends, so they can't serve as live feedback during the wait.

An app that shows them live should add another progress indicator. A simple loading animation would cover the gap. Thinking titles, in beta on Claude 4 and later models, are another candidate: these short status lines show what Claude is working on while it thinks, and they come in place of the summary.